To produce content suited to the type of request, an application first has to learn the type. It asks Claude to classify the user's input against a set of categories defined in advance, a step known as categorization. The answer determines which prompt template the application uses to generate the actual content, a step known as specialized processing. Together, these two steps make up a routing workflow with the Claude API.